**An unlisted MCP server is still running**

Seeing the VS Code extension's own server, the desktop app's connectors, or servers that users added to the desktop app in a locked-down Claude Code session is expected. They are in-process servers registered by the app that launched the session. Servers supplied through the `managedMcpServers` managed setting also keep loading, as does the built-in Claude in Chrome server when an administrator permits it alongside the managed set. All of these can coexist with the servers defined in a deployed `managed-mcp.json`.